To avoid being forcibly terminated by its client, a Model Context Protocol (MCP) server running as a stdio subprocess should quit without delay when told to stop. Only one graceful signal for that is portable, and it is also the main one: the server's standard input is closed, or a read from it returns end-of-file. A prompt exit at that point is a SHOULD-level requirement in specification version 2026-07-28.